To see a Managed Agents user message traced under an operation name of your choosing, open the span first and send the message while it is current. In Python, get a tracer for your service with `trace.get_tracer`, enter a `with tracer.start_as_current_span(...)` block, and put the Anthropic SDK call in its body. SDK tracing must already be set up, and your spans should go to the same observability platform as the Claude API's spans. The call that delivers the `user.message` event is `client.beta.sessions.events.send`:

```python
from opentelemetry import trace

tracer = trace.get_tracer("my-service")

with tracer.start_as_current_span("summarize_issues"):
    client.beta.sessions.events.send(
        session.id,
        events=[{"type": "user.message", "content": [{"type": "text", "text": "Summarize the open issues"}]}],
    )
```